**My call to Claude's usage endpoint gave one line per model for the entire month. I wanted a day-by-day trend. What did I miss?**

You left out `time_bucket_width`. In the Usage and Cost Analytics API, omitting it returns one row per model over the whole range. For a daily per-model token profile, set it to `1d`, put both ends of the range on UTC midnights, and set `limit=1000`:

```
GET /v1/organizations/analytics/usage
  ?group_by[]=model
  &time_bucket_width=1d
  &starting_at=<UTC midnight>
  &ending_at=<UTC midnight>
  &limit=1000
```

Your original form is still handy when you only need range totals per model. Both forms need a credential for this API, which depends on organization type and platform; individual accounts have none.